Dynamic workflows carry beta status on every model, so `claude-opus-5-6`, `claude-sonnet-5-6` and `claude-haiku-5-5` all get the feature at the same stage. The feature is part of Claude Managed Agents. It lets an agent write a workflow, a program that runs many agents and combines what they return, and start runs of that workflow. Using it requires the `managed-agents-2026-04-01` beta header.